`error C2259: ... cannot instantiate abstract class` is what the compiler reports when a Zoom Windows Meeting SDK listener class omits a pure virtual method (one declared with `= 0`). The notes under the error give the missing method's name, its parameter types and its location in the header. In the Zoom plugin guide's example, the missing method is `IAuthServiceEvent::onNotificationServiceStatus` at line 256 of `auth_service_interface.h`:

```
error C2259: 'AuthServiceEventListener': cannot instantiate abstract class
note: see declaration of 'AuthServiceEventListener'
note: due to following members:
'void IAuthServiceEvent::onNotificationServiceStatus(SDKNotificationServiceStatus,SDKNotificationServiceError)': 
  is abstract at auth_service_interface.h(256)
```